A legal assistant at a food manufacturer needs to explain why one case got a check-in email this week and another was passed over.

The run summary, `_summary.md`, written by the `/oc-status` skill in the litigation-legal plugin of Anthropic's claude-for-legal repository, has two tables for this. In them, OC means outside counsel and `[slug]` is the matter's short name:

```markdown
## Drafted for

| Matter | OC lead | Last updated | Reason for inclusion |
|---|---|---|---|
| [slug] | [lead] | [date] | [stale / upcoming deadline / --all / --slug] |

## Skipped

| Matter | Reason |
|---|---|
| [slug] | recent update (last touched [date]) |
| [slug] | no OC email in log — update with `/matter-update [slug]` |
```

A matter is included because it is stale, has an upcoming deadline, or was selected by the `--all` or `--slug` flag. A missing email address is fixed with `/matter-update [slug]`.